**`[sandbox]` line: `sandboxed commands run without network access`**

This line appears on Linux in the terminal running `claude-science serve` or in the output of `claude-science logs`. It means the Claude Science desktop app (now closed) started, but its sandbox has no network access. The sandbox runs socat only from system folders such as `/usr/bin`, never from conda, pixi, a cluster module or your home folder, even when you approved that copy. Environment setup fails with `Package downloads are being blocked by network policy`, even on a network that blocks nothing. Install socat system-wide, or ask your system administrator to. On Ubuntu or Debian:

```bash
sudo apt-get update && sudo apt-get install -y curl bubblewrap socat
```